**What Stagehand handles automatically**

Stagehand, the plugin that brings natural-language browser automation to Claude Code, takes care of three things automatically, according to its listing in the Claude marketplace. These are pagination (content split over several pages), tab management, and session cleanup. The user asks Claude for the web task, and the plugin manages these parts of the browsing itself.